**GovCloud terms for Claude Opus 5.6**

AWS GovCloud (US) applies two limits to Claude Opus 5.6 on Amazon Bedrock. The model is offered there only with zero data retention, and only to customers who are eligible for Enterprise Frontier Safeguards. Eligibility is what counts: the customer does not set up Enterprise Frontier Safeguards to gain this access. To learn whether a particular account can use the model in GovCloud, ask the AWS account team.